**New hire here, setting up a project for a client kickoff next week. When should the tag go on?**

Put it on now, before anyone starts working in the project. A project tag is a label on a claude.ai project, with a key such as `cost_code` and a value such as `CC-4410`. Usage and Cost Analytics API reports by project tag count usage toward whichever value the project had at the moment the usage occurred.

If the team works for three days and the tag is added afterward, those three days stay without a tag value, shown as `null`. Setting, changing or removing a tag never moves earlier usage. Reporting by project tag is in beta and requires a Claude Enterprise organization with access to project tags.